A marathon-training app's product manager connected the company's service to Claude months ago. Now she wants to check the wording of the new account-creation prompt, but it never shows up for her. A teammate whose connection failed yesterday can't get it to appear either.

The prompt is the **Continue with Claude** dialog box from sign-up from your connector, a part of signing in with Claude, which is in beta. Her case is simple: a person who already has the connector and has completed sign-in to the product doesn't see it. Removing the connector and adding it again brings it back.

Her teammate should look at the connector's button. When it reads **Reconnect** or **Re-authorize**, for example after a failed connection, Claude displays no dialog box.